A Go developer on a ferry-timetable service keeps token limits small in tests, and her deliberate failure test stops for the wrong reason. She sends this impossible recursive schema through structured outputs on the Claude API to provoke `schema_enforcement_failed`, the mismatch stop reason on models later than Claude 5.5:

```json
{
  "type": "object",
  "properties": {
    "next": { "$ref": "#" }
  },
  "required": ["next"],
  "additionalProperties": false
}
```

The request can stop at the token limit first unless `max_tokens` is at least 1,024. The name is `MaxTokens` in Go and C#, and `maxTokens` in Java and PHP.

The test is billed like any other request. Streamed or not, `content` holds only thinking or is empty, so it doesn't cover cut-short JSON or strict tool calls. Recursive schemas aren't supported; the API accepts this one, which belongs in this test only.